# Incident review: a plugin that vanished weeks after its release

**What happened.** An organization-owned plugin in a `manual` marketplace was updated through the Claude Platform Plugins API. The new version's content scan read `completed` with `fail`, but content scanning was off for the organization at the time. A scan normally blocks nothing in that state, so the release went ahead and members used the plugin. Weeks later an administrator turned scanning on. The stored `fail` counted from that moment, and members lost the plugin.

**Why the script gave no warning.** The Plugins API has no field that reports whether content scanning is on. A release script therefore cannot detect the setting, and it should treat every result other than `pass` or `warn` as blocking unless the team knows that scanning is off.

**Recovery.**

1. We set `served_version_id`, which names the version that members receive, to an earlier version whose scan did not withhold the plugin. Members had it back.
2. We read `reason` in the failed version's `content_scan` object, which gives the scan's main concern. The choices were to change the files and store a new version, or to accept the concern by allowing the failed scan in claude.ai. We changed the files.
3. Once the fixed version's scan read `pass` (a `warn` would also have been enough), we set `served_version_id` to it.

**Lasting effect.** Step 1 pinned the plugin permanently. Step 3 was necessary for that reason: on a pinned plugin, a fix is served only when someone chooses it.

**Follow-ups.** The release script now stops on any result besides `pass` or `warn`. It also reads the version again before deciding, because when a later read shows a different scan result than an earlier one, the later result is the one to act on.